**Q: My product's prompt and MCP configuration took months to tune. Which pieces of our requests stay out of the records in a client's own bucket?**

On Claude Platform, when a customer holds their own bucket under Enterprise Frontier Safeguards (EFS), their Transcripts leave out four parts of your requests:

1. Your system prompt
2. Tool definitions
3. MCP server definitions
4. Output schemas

Both pieces you named are on that list. This statement applies to Claude Platform, so don't assume it for other platforms. Tell the customer about these omissions after you create their linked workspace and before real traffic begins, so that they know what their Transcripts won't contain.